**What's the right order for cleaning up old sessions but keeping a log?**

We have months of Claude Managed Agents sessions piling up. I thought history expired by itself eventually. If it doesn't, how do I clear them while keeping a record for debugging?

**Answer:** History doesn't expire. Claude Managed Agents (beta) keeps it until you delete the session, and archiving a session leaves the history in place. To clear a session and still have a record:

1. Confirm that it isn't `running`, because a `running` session cannot be deleted.
2. Copy its events to your own logs with the events API.
3. Download any files the session produced that you want, since they are deleted with it.
4. Delete the session.